Pull requests at Hana's company seem to take a little longer to merge every month. No single week looks alarming, and as VP of engineering she tracks it in a spreadsheet she updates when she remembers.

The control-band monitoring harness in Stage 6 (Maintain) of the AI-native SDLC playbook works for process metrics as well as production ones. A control band is a range around a metric's normal level, watched by a deterministic script that invokes Claude. Drift rules catch slow movement that may never cross 3σ (three standard deviations): the Western Electric rules flag four of the last five readings above 1σ, or eight in a row above the mean. A drift rule counts as the 2σ tier.

Hana's platform engineer picks PR cycle time as the metric. When it trips a drift rule, the agent writes a report for engineering leadership.